**Changing a setting after attesting to it**

When the value that an automatic check reads moves away from the value on which an attestation was saved, that attestation is not in effect for as long as the two differ. This rule applies to automatic controls in Security posture results from the Claude Compliance API. If such a control displays an attestation at all, its value can be inferred without further lookup: it is Accepted risk (`accepted_risk`), the only kind shown there. That inference fails on manual controls, whose `attestation` field shows Completed (`completed`) as well as Accepted risk.